**Seeing which batches exist in a Workspace, newest first**

A developer who wants an overview of every Message Batch in a Workspace can get it from one Claude API endpoint. The batches arrive with the newest at the front of the list and older ones behind them, which puts recently created batches on the first page of results. The request that does this is `GET /v1/messages/batches`, and its name in the Message Batches API is List Message Batches.